**Briefing: Security and Performance Reviews in Claude Code**

Anthropic's guide on CLAUDE.md files, dated November 25, 2025, includes two examples of code review in Claude Code. Each relies on a different feature.

**Security review through a subagent.** A subagent works in isolated context, so information from earlier tasks does not interfere with its analysis. The guide warns that reviewing code in the conversation where it was just debugged lets those details color the result, and Claude may then overlook issues or dwell on concerns already resolved. After implementing a payment processor, for instance, the user would tell Claude to "use a sub-agent to perform a security review of that code" rather than continuing in the same conversation. Subagents work best, by the guide's account, in multistep workflows whose phases need different perspectives. Building calls for architectural context and feature requirements, whereas security review calls for fresh eyes on vulnerabilities alone.

**Performance review through a custom command.** Custom slash commands are repetitive prompts saved as markdown files in `.claude/commands/`, each named after its file. Saving `performance-optimization.md` makes `/performance-optimization` available in any conversation, and `$ARGUMENTS` or numbered placeholders such as `$1` and `$2` carry files or parameters into the prompt.

Among other areas, the guide's sample command has Claude inspect database and data access for connection pooling issues, absent query result caching, missing pagination on large result sets, inefficient joins or subqueries, missing indexes on frequently queried columns, and N+1 queries with missing eager loading. Under algorithm efficiency, it lists O(n²) or worse complexity when better exists, nested loops that could be optimized, redundant calculations, inefficient data structure choices, and missed opportunities for memoization or dynamic programming.